**Q: Callers on our Claude-powered phone line sit in silence while it looks up their order, yet our "first output" metric looks excellent. What's off?**

Your timer is probably stopping at the order-lookup tool call. Time to first output (TTFT) is generally defined as the wait until the first text or tool call appears, after any thinking, so a tool call normally does stop the clock. Voice is the exception. A tool call isn't speech, and the caller hears nothing when one is emitted. For a voice application built on Claude, let the clock run past any tool calls and stop it only when the first text arrives. That figure matches the silence your callers are reporting.